An auditor's assistant pastes three wallets and expects to see them listed back immediately. Claude runs checks first, and he wonders why.

Step OC-5 of the tres-wallets-upload skill, in the TRES Finance plugin for Claude Code, sets a hard gate. Claude must not show the preview until the Step OC-4 validation and the Tres API check for existing wallets are both fully complete; the skill calls showing it without the API check a violation.

The preview is a plain-text markdown table, not an HTML widget:

```
| # | Name | Address | Network | Tags | Status |
|---|---|---|---|---|---|
| 1 | Treasury Hot | 0xABCD...1234 | ETHEREUM | defi | ✅ New |
| 3 | Bad Wallet | invalid-addr | SOLANA | | ❌ Invalid address |
```

It comes with the summary line `X new | Y already exist | Z errors`, and errors are listed below the table by row number and description.